To test Claude's work against a team's own code and reviewers, a small sample is enough for the first set of test cases, and the step should stay short. Material comes first from three places. One is incidents, reverts and fix-forwards; another is bugs that got past review; the third is review comments that caught real problems. This is the advice on building a first eval set given in Anthropic's article "The path to an AI-native SDLC."